To find a project's value for a particular tag key, look up that tag key's `key` as a name in the response from Get Project Tags, a Claude Admin API endpoint that eligible Claude Enterprise organizations can use in beta. An entry such as `"foo": "string"` means the project's value for `foo` is `string`. These name and value pairs live in the `tags` map of the `BetaProjectTags` object.